**Q: For suspect parts still inside the plant, where does `ncr-writeup` look, and how quickly should we act?**

Two of the five containment locations in the `ncr-writeup` skill, the nonconformance report (NCR) skill in Anthropic's Claude for Manufacturing plugin, cover parts still in the plant.

`wip_at_machine`, for work in process, is found from rows at the cell or machine on the `inventory` tab (on-hand quantity by part and location), plus `production_output`. Its typical action is to stop the next operation and hold the parts at the cell, and its usual urgency is immediate.

`finished_goods` is found from `inventory` rows at a warehouse or cage location. The typical action is to move the parts to quarantine and tag them with the NCR reference, usually the same day.